**Our metric already improves about 5% a month, so I set a target of 6%. That counts as ambitious under Anthropic's metrics-review skill, right?**

No. That exact case appears in the metrics-review skill of Anthropic's product-management plugin as its warning about trajectory, meaning the trend a metric is already following: "If the metric is already improving at 5% per month, a 6% target is not ambitious." A target has to take the existing trend into account, and 6% sits barely above what is happening already. The skill also recommends setting two targets instead of one. The "commit" is the level you have high confidence of reaching, and the "stretch" is the ambitious one. By the skill's reasoning, 6% would not qualify as your stretch.